**Prevent misalignment, then detect it**

Coordinates from Claude refer to the image it processes, which may be a shrunken copy of the file you hold. A chart-parsing app can defend against that mismatch in two layers. Prevention comes from resizing each chart in your own code before upload, the most dependable method, since the sent image and the processed image are then the same and no rescaling math is needed. Detection covers the day that step yields a wrong size: adding the optional `"transformations": {"oversized_image": "error"}` to the image block makes the Messages API reject the request where it would otherwise have resized the image.